# Troubleshooting: Conversation Controls That Changed in Claude Desktop v1.46388.1

Several menu items and buttons appeared, disappeared or started working in Claude Desktop v1.46388.1 (2026-09-04). These entries cover what a user may notice after updating to it.

**"Mark as unread" is missing for chats.**
This is not a fault in the installation. The release removed that action for chats, and the removal was listed among the general changes.

**The Transcript view menu of a Code session has no Summary entry.**
The Summary transcript view was removed from that menu in the same release. A session that had Summary selected beforehand opened in the Normal view afterwards, which explains why an older session can look different from how it was left. A later release, v1.52386.0 (2026-09-10), added a setting under Settings > Claude Code for choosing whether new sessions open in the Normal, Thinking, or Verbose view.

**A sent message needs a correction on a third-party deployment.**
For third-party (3P) deployments, v1.46388.1 added an Edit button in Cowork and Chat sessions. It was added to the most recent message, so look for it on the last thing you sent. Use it to revise the text and send it again.

**"Restart conversation from here" does nothing in a Chat session.**
That was a bug in Chat sessions on third-party deployments, and v1.46388.1 fixed it. If the command has no effect, check whether the installed version predates that release.